**Copying a `bedrock_mantle` example for Claude Opus 5.6? Change the module**

Sample Rust code for Claude on Amazon Bedrock may build its client from `anthropic::platforms::bedrock_mantle`. A developer whose target is Claude Opus 5.6 can't reuse that import, because on Bedrock this model is available through `bedrock-runtime` only. The `anthropic` crate handles models with that restriction in a separate module, so the client for Claude Opus 5.6 has to come from `anthropic::platforms::bedrock`.